# Reference: from EFS mark to decision with the Claude API (Python SDK)

A platform asks for Enterprise Frontier Safeguards (EFS) on a customer's behalf by marking the customer's user profile as eligible. With the Claude API, the platform creates a user profile if the customer lacks one, then marks it using the same request as for zero data retention (ZDR). A single request can also do both.

Anthropic's decision usually comes within seconds, and a marked customer can still be declined. The Claude Console displays **Pending** or **Rejected** and has no indicator for an approval, so approvals are read from `GET /v1/user_profiles/{id}`. In Python, with the customer's user profile ID in `profile_id`:

```python
import anthropic

client = anthropic.Anthropic()

profile = client.user_profiles.retrieve(profile_id)

print(profile.programs)
```

The field to read is `programs.efs` (`Programs.Efs` in C# and Go), and its `status` decides the next move.

| `programs.efs.status` | Meaning | Action |
| --- | --- | --- |
| `pending` | No decision yet | Keep the customer's requests out of the workspace with EFS on, and check later. |
| `active` | Approved | Go on once the `storage` and `human_review_exemption` features are `active` too. |
| `rejected` | Declined or withdrawn | Treat them as a customer without EFS. A second mark leaves the result unchanged. |

`programs.efs` itself can be empty, which means the customer has no EFS status at all. The empty value depends on the SDK language:

| Language or format | Empty value |
| --- | --- |
| JSON | `null` |
| Python, Rust | `None` |
| Ruby | `nil` |
| Java | `Optional.empty()` |